**How SEP-2260 arrived at a prohibition on standalone server requests**

In the Model Context Protocol (MCP), a server can send requests to a client as well as answer them. SEP-2260, a Standards Track proposal created on 2026-02-16 that reached Final status, restricted three of these server-to-client requests: `roots/list`, `sampling/createMessage` and `elicitation/create`. Each one **MUST** be associated with an originating client request, such as a `tools/call`, `resources/read` or `prompts/get` that the server is processing. A standalone request, meaning one sent with no such client request behind it, **MUST NOT** be implemented. The operational server-to-client `ping` is exempt.

The MCP Transports Working Group, which authored the proposal, weighed three other approaches and turned down all of them.

The first was soft deprecation. The specification would have said **SHOULD NOT**, which discourages standalone requests of the three types while still permitting them. The proposal chose the stronger **MUST NOT**.

The second was to change nothing. The 2025-11-25 transport specification said that messages a server sends while answering a POST request over Streamable HTTP **SHOULD** relate to the originating client request. SEP-2260 declined to keep that wording and changed the keyword to **MUST**.

The third was an opt-in. A capability flag, named `sampling.standalone` or something similar, would have served servers that wanted to issue requests outside any client operation. That flag was rejected too, so the proposal defines no capability that unlocks the standalone pattern.

As a Final proposal, SEP-2260 is a historical record of the design as accepted. Later protocol changes are not reflected in it, and the current MCP specification and its changelog hold the authoritative requirements.